**Q: First week with the Claude API here. If my request says nothing about reasoning, does Claude reason or not?**

In the Messages API, thinking is on by default. Thinking is the scratch work that Claude does before it answers. With the default, Claude thinks when a request calls for it, and the response omits the text of that thinking.

Defaults do vary by model. If thinking is off by default on the model you use, set the `thinking` field to a value that the model accepts, and that turns it on. This Python SDK call shows where the field goes:

```python
client = anthropic.Anthropic()

response = client.messages.create(
    model="claude-opus-5-6",
    max_tokens=16000,
    thinking={"type": "adaptive"},
    messages=[{"role": "user", "content": "Why does my binary search loop forever?"}],
)
```